Four skills in the Rootly plugin for Claude can be reached through short alias commands. To prepare a post-incident review with retrospective, the command is /action. Assessing an alert with alert-triage goes through /alert, and working on coverage with on-call goes through /cover. Drafting updates with incident-communications has two commands that point to it, /announce and /brief.